Marta maintains a throwaway Docker image where Claude Code rebuilds a test environment from scratch every night. She already runs it in `bypassPermissions` mode, the permission mode meant for isolated containers and VMs, yet it still stops to ask before some deletions. Those are Bash `rm` and `rmdir` commands aimed at critical paths, such as the working directory itself.

Claude Code v2.1.311 or later can skip that prompt if it starts with `CLAUDE_CODE_EVEN_MORE_DANGEROUSLY_SKIP_PERMISSIONS=1` in its environment:

```bash
export CLAUDE_CODE_EVEN_MORE_DANGEROUSLY_SKIP_PERMISSIONS=1
claude --permission-mode bypassPermissions
```

The cost is a safety prompt for destructive deletes. Once the variable is set, something like `rm -rf ~` may execute without Marta being asked. It belongs only in an isolated environment whose contents she can afford to lose, which describes her container and does not describe her laptop.